**Managed agent with fast mode, moving to Claude Fable 5.2**

*I read that Claude Fable 5.2 supports fast mode, so I was going to leave the speed setting alone on my Claude Managed Agents agent and only change the model.*

Take it out. Fast mode support on Claude Fable 5.2 applies to Messages API requests. In Claude Managed Agents, if the agent's `model` object has `speed: "fast"`, remove that setting as you move the agent to `claude-fable-5-2`.

While editing the agent, check whether it has an advisor. The advisor's `model` is a second model name to update, and it should be set to `claude-fable-5-2` or `claude-mythos-5-2` at the same time as the agent's model.